Speakers from Clay, Emergent, CFO Silvia (ProCap Financial) and Sequoia Capital were scheduled together for "Building AI-native: What three founders bet on and what they'd change." On the same day, Fleet AI was listed for "Claude & the self-driving company," Descript for "Evals for subjective, stateful agents," AutonCorp for "Claude and Sol the trophy tomato" and Hex for "Do agents dream of data models?" All of these outside-company sessions appeared on the May 7, 2026 agenda of Anthropic's Code with Claude: Extended San Francisco.